OilPriceAPI, the oil, gas and commodity price plugin in the Claude marketplace, has a demo mode that works instantly and needs no API key. The condition is that demo mode covers only a limited commodity set. According to the plugin's listing, a free API key from oilpriceapi.com "unlocks everything."